Applying a changed setting to Claude Code's self-hosted Agent Proxy differs by platform. In Kubernetes, the environment variables live in the pod spec's `env` field, so you edit that field, roll the new spec out, and wait until the rollout is done. On a VM, if your edit was made directly in the proxy's service file, one extra step comes ahead of restarting the proxy: run `sudo systemctl daemon-reload`.